A process engineer suspects a defect has appeared before and wants to know whether the earlier fix worked. The register entry shows that field empty. In the claude-for-manufacturing plugin's quality register record, that emptiness is not reassurance.

`previous_fix_held` is a boolean or null. It is null when there is no prior record or no searchable history, and a null value is never read as true. Two neighboring fields give the history that does exist: `prior_ncr_refs` lists references taken from the `related_records` of the nonconformance report (NCR), and `recurrence` is the NCR's own value, unchanged. `ncr-writeup` writes all three. A first occurrence is recorded like this:

```yaml
recurrence: first_occurrence
prior_ncr_refs: []
previous_fix_held: null
```